`created_at` and `created_by` describe a project's origin in the response of Get Chat Project Usage, a Claude API endpoint for Claude Enterprise organizations using the `read:analytics` scope. `created_at` is the creation timestamp in RFC 3339 format. `created_by` is the creating user, with `type` (always `user`), `id` and `email_address`. Both are null if the project was deleted before attribution was recorded, and `created_by` is also null if the creator's account no longer exists.

```json
{
  "created_at": "2019-12-27T18:11:19.117Z",
  "created_by": {
    "id": "id",
    "email_address": "email_address",
    "type": "user"
  }
}
```